`granular-scopes.md` is a reference file in the `oauth` skill of the Zoom plugin, a partner-built Claude plugin kept under `partner-built/zoom-plugin` in the GitHub repository anthropics/knowledge-work-plugins. It maps Zoom API endpoints to granular OAuth scopes. For the Zoom Phone groups Dial by Name Directory, Emergency Addresses, Emergency Service Locations, External Contacts, Fax and Firmware Update Rules, scope names follow the pattern `phone:<action>:<resource>:<level>`. Every endpoint in those six groups appears with both an `:admin` and a `:master` variant, for example:

```
phone:read:directory:admin
phone:read:directory:master
```